**Full history as a store of past lookups**

The `messages` history of a multi-turn Claude API agent holds every tool result returned so far, and Claude can draw on those results in later turns without repeating the call. Anthropic's inventory example, written for `claude-opus-5-6` with made-up records and illustrative output, shows this. The first question fetches product MUG-7 and supplier SUP-2. The follow-up, about MUG-9, fetches only MUG-9, yet the reasoning still uses the 200-unit minimum order from the SUP-2 record retrieved earlier.